Omar, a network administrator at a manufacturer, notices usage data from the Claude apps gateway passing through the corporate proxy on its way to a collector inside the same network. He added the collector's subnet to the bypass list, and nothing changed.

When `HTTPS_PROXY` is set, the Claude apps gateway sends telemetry exports through that proxy. `NO_PROXY` exempts an internal collector, but CIDR ranges don't match. Omar lists the collector by hostname or by a domain with a leading dot, which requires Claude Code v2.1.277 or later on the gateway server:

```bash
NO_PROXY=.internal.example.com
```

An entry without a leading dot matches only that exact name, not names under it. He also confirms the gateway can reach the collector without the proxy. If proxy-only egress is turned on, he allows the collector in the proxy instead, since any `NO_PROXY` entry keeps proxy-only egress off.